**Importing, reading, editing and deleting a Zoom Contact Center flow**

To import a flow through the Zoom Contact Center API, a client sends POST to `/contact_center/flows`; that operation is named `ImportFlow`. Seeing which flows exist takes a GET on the same path, named `listFlows`. Work on a single flow moves to `/contact_center/flows/{flowId}`, where fetching it is GET (`getAFlow`), changing it is PATCH (`EditFlow`) and removing it is DELETE (`DeleteFlow`). All five operations appear under the Flows tag of the endpoint inventory in the Zoom plugin for Claude.

```
POST https://api.zoom.us/v2/contact_center/flows
```